A district curriculum coordinator is reviewing how Claude turns one lesson into tiered versions, and she wants to know what Claude produces first: the teacher plan or the student sheets.

It produces neither. In Anthropic's k12-lesson-differentiation skill, published in the GitHub repository anthropics/k12-teacher-skills, Claude first writes a file called `differentiation.json`. The skill adapts an existing lesson into below, at and above proficiency-level versions, and it outputs four documents: a teacher plan and three tier documents. The JSON file is the common baseline for all four.

The skill has Claude write it at Step 5a, on every output path, before any document exists. Whether the final set becomes Word files, Claude Docs or Design pages, the content is settled in `differentiation.json` first, and the four documents are then made from it.